**Q: Checking my understanding: after Claude for Manufacturing publishes one of its dashboards, I get a link in chat rather than the whole dashboard again?**

Correct. Under the Claude for Manufacturing artifact style, a published dashboard is not also pasted into the conversation, and the run reports the dashboard's URL instead. This belongs to the style's rule against delivering a page twice. The plugin has two live dashboards, Operations and the Quality Register, which are published to the user's own Claude artifact store and updated in place. That store is not Microsoft 365 and is not a system of record.